The acknowledgment of `tasks/cancel` in SEP-2663, the Model Context Protocol (MCP) Tasks Extension proposal created 2026-04-27, does not confirm that the task has stopped. A server may record the cancellation request and reply before the worker has transitioned the task. Clients must not read the ack as strongly consistent; one that wants the post-cancel status calls `tasks/get`, the same read used for all other state observation. Since the SEP is Final and kept for the historical record, the current specification has the last word on requirements.